Keeping one voice across video segments depends on `audio_urls`, which Sora 2 i2v lacks, according to the QuickDesign skill in anthropics/claude-plugins-community: Sora 2 has cleaner native audio but its voice drifts between segments, it offers only 4/8/12s and costs ~700 credits per 12s. Kling 2.1 Standard is cheapest but limited to 5 or 10s with no reference grammar. When several models are viable, the skill's model picker recommends Seedance 2.0 R2V (reference-to-video), with reference labels, `audio_urls` voice lock, a 4-15s grid and ~480 credits per 12s, as the default for multi-segment UGC (user-generated-content style) video.